# Meeting minutes: feature questions about Claude Platform on AWS

**Agenda.** The team's slide-building assistant runs on the first-party Claude API. Attendees checked whether its features carry over to Claude Platform on AWS, the Anthropic-operated platform reached through an AWS account.

**Item 1: Agent Skills.** The assistant uses the pre-built PowerPoint Skill and one custom Skill. Both kinds are named in the `container.skills` parameter, exactly as on the Claude API. The four pre-built Skills (PowerPoint, Excel, Word and PDF) need no extra setup on Claude Platform on AWS. No change is required to the parameter.

**Item 2: running code.** One attendee asked where the chart-drawing code would run. The code execution tool runs it in Anthropic's managed sandbox.

**Item 3: tools.** All tool use capabilities are available, so the assistant's tool use stays in the plan.

**Item 4: thinking.** Adaptive thinking and the effort parameter accept the same parameters as on the Claude API. Extended thinking does too, but only on the models that support it, so support must be confirmed for any model the team selects.

**Item 5: future features.** Anthropic operates both platforms, and for that reason most new features and beta headers reach Claude Platform on AWS without a separate integration step. A beta feature is requested with the standard `anthropic-beta` header. Attendees noted the word "most": the platform has documented feature limitations that are exceptions to parity.

**Actions.** One engineer will compare the assistant's beta headers against the feature limitations. Another will record which of the candidate models support extended thinking.